# Troubleshooting `notifications/cancelled` in MCP 2026-07-28

These entries cover the Model Context Protocol (MCP) cancellation notification, `CancelledNotification`, which a client sends to withdraw a request it issued earlier.

**A cancellation shows up for a request that already completed.**
This is permitted and does not by itself indicate a client bug. The request SHOULD be in flight, but latency between the two sides means the notification MAY land after the work has finished.

**The server keeps working after the client cancels.**
The notification tells the server that the result will not be used, so the processing tied to that request SHOULD cease. Check that the server matches `params.requestId` to the running work and stops it.

**A client receives `notifications/cancelled` from its server.**
Look at the transport and the ID. Over stdio, the server sends this notification for a single purpose, ending a `subscriptions/listen` stream, and the ID it references is that of the `subscriptions/listen` request that opened the stream. If the ID belongs to some other request, the server is breaking the protocol, because servers MUST NOT cancel any other request this way.

**The cancellation message seems malformed.**
Compare it with this valid message:

```json
{
  "jsonrpc": "2.0",
  "method": "notifications/cancelled",
  "params": {
    "requestId": "123",
    "reason": "User requested cancellation"
  }
}
```

The `params` object, typed `CancelledNotificationParams`, is required. The ID of the target request goes in `params.requestId`, and `reason` may be omitted.

**The client is waiting for a reply to its cancellation.**
The message is a JSON-RPC notification, which does not expect a response, so the client should stop waiting.